# Two separate choices: the platform you call and the provider that hosts the sandbox

Planning a self-hosted sandbox for Claude Managed Agents involves two lists of vendors that are easy to confuse. One names the platforms through which you use Managed Agents. The other names sandbox providers, where an environment worker (the process that claims queued sessions and executes tool calls) can run.

## Platforms that offer the feature

Self-hosted sandboxes carry beta status on every model.

| Platform | Managed Agents status | Models | Note |
| --- | --- | --- | --- |
| Claude API | Beta | All | None |
| Claude Platform on AWS | Beta | All | The worker authenticates with AWS IAM (SigV4) or an API key generated in the AWS Console |
| Claude Models on Google Cloud (Anthropic managed) | Beta | All | You write the worker, and it calls the Environments Work endpoints |

The required beta header for the feature is `managed-agents-2026-04-01`. The model is configured on the agent, not on the environment.

## Providers with their own guides

Eleven sandbox providers publish instructions for running these sandboxes on their platforms:

* AWS Lambda MicroVMs
* Blaxel
* Cloudflare
* Daytona
* E2B
* Fly.io
* GKE Agent Sandbox
* Modal
* Namespace
* Superserve
* Vercel

AWS and Google names show up in both lists with different meanings. AWS Lambda MicroVMs and GKE Agent Sandbox are sandbox providers with guides. Claude Platform on AWS and Claude Models on Google Cloud (Anthropic managed) are platforms for using Managed Agents, and workers there authenticate with the platform's credentials, since environment keys generated in the Claude Console don't work on them.